**Midway through a Claude Tag channel swap: the new Slack IDs applied cleanly, but Claude is off in the new channel. Did Terraform break something?**

Probably not. A replacement of the Claude Tag channel resource (Claude Tag API beta, Claude Enterprise organizations only) runs as three applies. If Claude was on in the old channel, the first apply set `enabled = false` along with `deletion_protection = false`. The second apply, which changes `slack`, leaves that line in the resource block, so Claude is off in the new channel from the second apply until the third.

Finish the sequence: the third apply sets `deletion_protection = true` and the `enabled` value that the new channel needs. The gap lasts as long as you wait between those two applies.